# Lab: Write a Python Preflight Check for Message Batch Requests

Claude's Message Batches API processes Messages requests asynchronously and accepts almost anything the Messages API accepts. A few parameters return a validation error, and a short Python function can flag most of them before submission. Here `params` is a dictionary of one request's Messages parameters.

```python
def batch_problems(params: dict) -> list[str]:
    problems = []
    if params.get("stream") is True:
        problems.append("stream: true")
    if params.get("max_tokens") == 0:
        problems.append("max_tokens: 0")
    for key in ("speed", "fallbacks", "server_timeout_minutes"):
        if key in params:
            problems.append(key)
    return problems
```

**What the function misses.** Two unsupported items from Async tools go unchecked: `status` on a `tool_result` block and the `wait_20261101` tool. Review your tool-use code for them.

**Why it doesn't reject betas wholesale.** Most beta features can be batched, including Resumable Messages, the beta that continues a long response in a later request. The check names `server_timeout_minutes` (Server timeout, beta) specifically, since a batch request uses the default server timeout.

**What a `max_tokens: 0` hit means.** That value is cache pre-warming, which batches don't support; `max_tokens` must be at least `1`. An ephemeral cache entry written during batch processing would likely expire before the follow-up request runs.

**What to do about caching instead.** If the batched requests share context, consider prompt caching with the 1-hour cache duration. A batch can take longer than 5 minutes to process, and the 1-hour duration can give better cache hit rates.